**Which part of Windsor.ai for Shopping Feeds fits the question?**

The Windsor.ai for Shopping Feeds plugin for Claude has six skills: facebook-ads, google-ads, google-analytics-4, google-merchant-center, google-search-console and microsoft-ads. It also includes an analyst named shopping-analyst. The subject of a question decides which one applies.

**If the question is about paid ads,** the platform decides the skill. All three ad skills both analyze and manage their platform through Windsor.ai.

- For Meta Ads, meaning Facebook and Instagram ad placements, facebook-ads handles campaign, ad set or ad metrics.
- For Google Ads, google-ads handles campaign, ad group or keyword metrics such as cost, impressions and clicks.
- For Microsoft Advertising (Bing Ads), microsoft-ads handles campaign, ad group, keyword or ad metrics such as spend.

**If it is about the product feed or Shopping results,** google-merchant-center applies. It covers clicks, impressions and CTR (click-through rate) by product, and it can update Google Merchant Center products as well as analyze them.

**If it is about website or app activity,** google-analytics-4 analyzes Google Analytics 4 (GA4) data: sessions, users, new users, engagement and conversions/key events.

**If it is about unpaid search traffic,** google-search-console analyzes a site's organic Google Search performance, including clicks, impressions, CTR and average position.

**If the work takes several steps across platforms,** shopping-analyst is meant for it. This shopping feeds analyst for Windsor.ai works across Google Merchant Center, Google Ads, Meta Ads, Microsoft Ads (Bing Ads), Google Analytics 4, Google Search Console, Shopify and WooCommerce.